A valid credential alone doesn't complete a direct HTTP call to Claude on the Claude API. The request must also state the API version and declare its content as JSON. A client SDK supplies both, along with authentication, so the duty falls on developers who build requests themselves. They add these two lines next to the credential header:

```http
anthropic-version: 2026-10-21
content-type: application/json
```

The date shown is an example of an API version. The two always-required headers are named `anthropic-version` and `content-type`.